To verify signatures on Claude's identity tokens, a developer named Viktor plans to download Anthropic's public key once and paste it into his OAuth 2.0 server's config file. The server's outbound traffic is also blocked by a firewall.

A Claude Tag authorization server connection needs a different setup. His server must be able to reach `https://identity.anthropic.com` and fetch Anthropic's signing keys from the JSON Web Key Set (JWKS):

```text
https://identity.anthropic.com/agents/jwks.json
```

This is the URL named by `jwks_uri` in the OpenID Connect discovery document. Viktor configures his verifier with three rules:

- Accept the ES256 algorithm only.
- Select the key by the token's `kid`.
- When a token carries an unknown `kid`, refetch the JWKS before rejecting the token.

A pasted key can't satisfy the third rule, so he opens outbound access to that host and points a standard JWT or OIDC library at the JWKS URL.